**The `session.budget_reached` webhook for fleets**

`session.budget_reached` is a Claude Managed Agents webhook that reports when a session has paused on its budget, the enforced spend cap set at session creation. It suits fleets of sessions that are not being streamed. Subscribing to it takes the place of holding an event stream connection open just to catch a `budget_reached` stop. Session budgets belong to the Managed Agents beta, which uses the `managed-agents-2026-04-01` header.